Web tools are switched off unless the agent needs them, and the permission policy is `auto`. That is the pattern a developer finds in Claude Code's Managed Agents examples from version 2.1.290 onward, since that release changed the examples to follow it. The examples belong to the skill named `claude-api`.